**Q: I'm writing the parser for resource listings in my MCP client. What does a response look like?**

Here is an example `resources/list` response from the Model Context Protocol (MCP) 2026-07-28 specification:

```json
{
  "jsonrpc": "2.0",
  "id": 1,
  "result": {
    "resultType": "complete",
    "resources": [
      {
        "uri": "file:///project/src/main.rs",
        "name": "main.rs",
        "title": "Rust Software Application Main File",
        "description": "Primary application entry point",
        "mimeType": "text/x-rust",
        "icons": [
          {
            "src": "https://example.com/rust-file-icon.png",
            "mimeType": "image/png",
            "sizes": ["48x48"]
          }
        ]
      }
    ],
    "nextCursor": "next-page-cursor",
    "ttlMs": 300000,
    "cacheScope": "public"
  }
}
```

The result holds `"resultType": "complete"`, a `resources` array, `nextCursor` for the next page, and the caching fields `ttlMs` and `cacheScope`. The values 300000 and `"public"` belong to this example. The entry shown has `uri`, `name`, `title`, `description`, `mimeType` and `icons`, and its icon has `src`, `mimeType` and `sizes`.